**Q: We've hooked up our ERP to the Claude for Manufacturing plugin, but nobody has loaded an approved supplier table yet. Where does supplier-quote-request get its candidate suppliers?**

From the ERP's vendors, and only from those. The supplier-quote-request skill normally draws candidates from the approved supplier list. When that table is unavailable, it instructs Claude to fall back to ERP vendors and flag every one of them as not confirmed approved.

Should both the approved table and the ERP be missing, the candidates are whichever suppliers the buyer names. Those carry the same label: not confirmed approved. In each case the candidate supplier list is an internal document and stays outside the package suppliers receive.